A beekeeper asks the maker of a hive-inspection log to cut the app off from his Claude account. The developer searches the **User events** tab in the Claude Console, which covers sign-ins from the last 28 days, and can't find his **Connection ID**.

The beekeeper can do it himself. With Sign in with Claude (beta; behavior can change), a user goes to claude.ai, opens **Settings > Account**, and unlinks the app under **External apps you signed in to with Claude**. That ends the sign-in connection, the record of the lasting link between app and account.

An unlink can't be undone: linking again takes a new sign-in with offline access approved, which makes a new connection. The refresh token stops working at once, the access token stops within a few minutes, and the ID token stays valid until 10 minutes after issue. Anthropic doesn't notify the app.